**A Linked billing connection belongs to one app**

A connection in Linked billing (a beta feature of Claude Platform OAuth) ties a customer's Claude organization to the OAuth app that the customer approved, so that the customer pays for their Claude usage in the developer's product. The connection works only with the app that the customer linked, and a different app can't use it. For that reason, Linked billing should stay on one production app for as long as the product offers it.